A podcast network feeds whole seasons of transcripts to a model to produce episode guides. Its developer assumes that a cheaper Claude model will hold less text and starts designing separate chunking logic for each one.

That work is unnecessary for the current lineup. Claude Fable 5.2, Claude Opus 5.6, Claude Sonnet 5.6, and Claude Haiku 5.5 each offer a 1M-token context window and 128K tokens of maximum output on the synchronous Messages API. Switching among the four leaves those limits unchanged.

They do differ in reliable knowledge cutoff, the date through which a model's knowledge is most extensive and reliable. It is June 2026 for Claude Fable 5.2 and Claude Haiku 5.5, and October 2026 for Claude Opus 5.6 and Claude Sonnet 5.6. For the network's current-affairs shows, the latter pair has the more recent knowledge.